**Q: Our maintenance software isn't one of the systems Claude for Manufacturing has a connector for. What happens when I name it during setup?**

The `onboarding` skill has Claude accept the name as given and tell you what happens next, and nothing more. Its example wording is: *"No supported connector for Limble. I'll run your maintenance data on exports for now and look at connector options at the end of setup."* At that moment Claude is told to run no search, give no setup steps and make no mention of `custom-connector`. Connector options are handled once, in Step 12 of the skill, for every system at the same time.